Having written only for his own developers until now, a newly promoted product director must prepare a report for the company's board, and he suspects his usual level of detail is wrong. The stakeholder-update skill in Anthropic's Product Management plugin tells Claude to ask who an update is for, and it defines five audiences:

- **Executives / leadership**: high-level, outcome-focused, strategic framing, brief.
- **Engineering team**: technical detail, implementation context, blockers, decisions needed.
- **Cross-functional partners**: context-appropriate detail, with a focus on shared goals and dependencies.
- **Customers / external**: benefits-focused, with clear timelines and no internal jargon.
- **Board**: metrics-driven, strategic, risk-focused and very concise.

For the director, naming the board as the audience points toward metrics and risks in a very short report, in place of the implementation context his engineers receive.